An insurance quote chatbot is hosted on AWS, and its developer wants to call Claude through Amazon Bedrock from Rust. He turns on the crate option named `aws`, since the name looks right, and then goes looking for a Bedrock client.

In the Anthropic Rust SDK (beta), that Cargo feature belongs to a different platform. The `aws` feature and `aws` module serve Claude Platform on AWS. Amazon Bedrock has two clients, and a single feature, `bedrock`, covers both.

| Platform | Feature | Module |
| --- | --- | --- |
| Amazon Bedrock (`bedrock-mantle`) | `bedrock` | `bedrock_mantle` |
| Amazon Bedrock (`bedrock-runtime`) | `bedrock` | `bedrock` |
| Claude Platform on AWS | `aws` | `aws` |

The fix is to run `cargo add anthropic --features bedrock`. He then imports from `anthropic::platforms` either `bedrock_mantle`, if the chatbot uses `bedrock-mantle`, or `bedrock`, if it uses `bedrock-runtime`.